A Blueprint node in Zoom's Unreal Meeting SDK wrapper may be renamed, or its signature may change, between wrapper releases. The wrapper's version can also trail the newest native platform SDK versions. These are the two drift signals that developers are told to watch by the Unreal Reference Map, part of the partner-built Zoom plugin for Claude in the GitHub repository anthropics/knowledge-work-plugins.